Meeting transcripts go into a Java project-management tool, and action items come out. Each item needs an assignee list that isn't empty and a due date in date form, rules the developer now restates in prose in every prompt.

The Claude Java SDK accepts Swagger Core (OpenAPI 3) annotations for type-specific constraints in structured outputs, where the SDK derives the reply's JSON schema from a class. Use `@ArraySchema` and `@Schema` from `io.swagger.v3.oas.annotations.media`:

```java
static class ActionItem {
    @ArraySchema(minItems = 1)
    public List<String> assignees;

    @Schema(format = "date")
    public String dueDate;

    public String task;
}
```

Stay within the supported subset of JSON Schema. The Java SDK doesn't transform schemas; its local validation rejects unsupported constraint keywords but leaves values unchecked, so an unsupported `"format"` value might fail only at the API.